**How to Source and Tag Authority in a dpa-review Memo**

These steps follow the dpa-review skill of the privacy-legal plugin in Anthropic's claude-for-legal repository, which directs Claude's review of a Data Processing Agreement.

1. **Take team positions from the playbook.** Notice periods, breach timelines and acceptable/unacceptable floors come from `## DPA playbook` in `~/.claude/plugins/config/claude-for-legal/privacy-legal/CLAUDE.md`.

2. **Take regulatory floors from primary law.** Research the currently operative rule for each applicable regime and cite primary sources before stating a floor.

3. **Stop when research runs thin.** Under the "no silent supplement" rule, if the configured legal research tool returns few or no results, report what was found and do not fill the gap from web search or model knowledge without asking. Offer four options: broaden the query, try a different tool, search the web with results tagged `[web search — verify]`, or flag as unverified and stop. A lawyer decides whether lower-confidence sources are acceptable.

4. **Tier model-knowledge citations.**
   - `[settled]`: stable, well-known references such as GDPR Art. 28, Art. 33's 72-hour breach notice and SCC Decision 2021/914. They are still verified before filing, at lower priority.
   - `[verify]`: implementing regulations, regulator guidance, case holdings, adequacy decisions, SCC modules and versions, UK Addendum / IDTA status, thresholds and effective dates.
   - `[verify-pinpoint]`: subsection letters, clause and paragraph numbers, volume/page references. These carry the highest fabrication risk and are always checked against a primary source.

5. **Preserve the other tags.** Tool-retrieved citations keep `[Westlaw]`, `[Commission / regulator site]` or the MCP tool name, web results keep `[web search — verify]`, and user-supplied citations keep `[user provided]`. Tags are never stripped or collapsed, because tiering shows where verification is needed: "a reader who verifies everything verifies nothing."